**Q: I've got a workflow split over several Claude Code slash commands that pass progress along in a file. How would you test the handoff?**

Follow the file through its whole life. The Command Sequence scenario in the testing-strategies reference of the plugin-dev plugin's command-development skill does this with three example commands and a state file, the file that carries state between invocations. The first command should create it, the second should read it and run its step, and the last should clean it up:

```bash
> /workflow-init
# Verify: State file created

> /workflow-step2
# Verify: State file read, step 2 executes

> /workflow-complete
# Verify: State file cleaned up
```